# Commit log: cleaning up a pasted Claude vision script

A developer pasted Anthropic's Python vision example for the Messages API into a new repository. These commit messages record what happened next.

**Commit 1: Import example unchanged**
The script calls `messages.create` twice. The first call carries the picture as a `base64` source, and the second uses `{"type": "url", "url": "https://platform.claude.com/docs/images/vision-example.jpg"}`.

**Commit 2: Delete the second request**
Both calls send one picture with one question, "What is in the above image?". The pair exists to show two delivery options, and real code should send only one of them. Keeping `base64`.

**Commit 3: Drop the TODO about a vision flag**
I had left a note to find the argument that turns on image input. The example uses none. The call is the ordinary one, with `model`, `max_tokens` and `messages`, and the picture is part of the message content.

**Commit 4: Comment the encoding line**
`httpx2.get(image_url).content` downloads the bytes, `base64.standard_b64encode` encodes them, and `.decode("utf-8")` yields the string for the `data` field.

**Script after commit 4**

```python
import anthropic
import base64
import httpx2

image_url = "https://platform.claude.com/docs/images/vision-example.jpg"
# download -> base64 -> UTF-8 string
image_data = base64.standard_b64encode(httpx2.get(image_url).content).decode("utf-8")

message = anthropic.Anthropic().messages.create(
    model="claude-opus-5-6",
    max_tokens=1024,
    messages=[
        {
            "role": "user",
            "content": [
                {
                    "type": "image",
                    "source": {
                        "type": "base64",
                        "media_type": "image/jpeg",
                        "data": image_data,
                    },
                },
                {"type": "text", "text": "What is in the above image?"},
            ],
        }
    ],
)
print(message)
```